Claude Tag, where Claude takes requests as `@Claude` in a workspace's channels and threads, can be handed a whole task or responsibility instead of a one-off question. Delegating this way follows four steps: pick the work, write the request, let Claude work, and review the result. The request has a bigger job than a quick ask does. It should give Claude enough understanding of the work to know when to step in, when the work is done, and how to decide something while the requester is not around.